An equity researcher covering banks wants to show how much profit each one earns on what its owners have put in, and how much it earns on everything it holds. She needs two consistent formulas to apply across the peer group. Anthropic's financial-services repository includes the comps-analysis skill, which guides Claude through comparable company analysis in a spreadsheet. It defines two return ratios:

```excel
ROE = Net Income / Shareholders' Equity
ROA = Net Income / Total Assets
```

ROE is return on equity and ROA is return on assets. Net income sits on top in both. ROE divides it by shareholders' equity, which answers her first question, and ROA divides it by total assets, which answers her second. The skill also lists ROE among its optional additions for financial services companies, alongside Net Interest Margin and Efficiency Ratio, to be added only if critical to the analysis.